`onAppSignalPanelUpdated` is the Windows-only method of the Zoom Meeting SDK's IMeetingServiceEvent interface. It fires when the app signal panel is updated and receives a pointer to an `IMeetingAppSignalHandler`. The declaration sits in an `#if defined(WIN32)` block, and the Zoom plugin's implementation guide says it must be implemented on Windows:

```cpp
#if defined(WIN32)
    void onAppSignalPanelUpdated(IMeetingAppSignalHandler* pHandler) override;
#endif
```